**Tracing each number in a memo to its origin**

A senior partner circles the Q3 revenue figure in Omar's memo and writes, "Where is this from?" Claude drafted the memo from connected data platforms, and Omar is about to look up every number again by hand.

He can ask in the same conversation instead. Claude can trace every number and claim in the memo back to its source and show where each piece of information came from. A follow-up prompt names the details he needs:

```
Cite the exact source for each metric: platform name, date pulled,
and which filing or transcript. Show me where the Q3 revenue number
came from and the specific competitor data points.
```

Memos built on financial data connectors use capabilities available to Claude Enterprise customers, and the connectors may require provider subscriptions or licenses.